`browserFallback` is a boolean in the `inferenceIdpOidc` object of Claude Desktop on third-party (3P) (since version 2.7032.0). With the broker sign-in flow, where `inferenceIdpAuthFlow` is `broker`, it lets sign-in continue in the system browser if the OS Microsoft Entra broker is missing or reports a fault. Register the redirect URIs of both flows, and leave `resource` unset. After a fallback, the app stores any refresh token that the identity provider returns. A Conditional Access policy that checks the device can refuse the browser sign-in.